**The symlink check in `acceptEdits` mode**

The symlink check applies to each path that Claude Code handles in the `acceptEdits` permission mode, in sessions on your computer. That mode auto-approves writes only within a scope made of your working directory and `additionalDirectories`. Because of the check, what counts is where a path resolves. A write whose path resolves to a location outside that scope isn't auto-approved, just as a path that plainly points outside it isn't.